**My `remote-server.log` says `sets an unattended limit of 60 minutes`. Is that a warning?**

No, it's a confirmation. On a Linux host used for Claude Desktop SSH remote sessions, that line means the unattended time limit from `/etc/claude-desktop-ssh/settings.json` is in force for the device whose remote server wrote the log. After 60 minutes with no connection from Claude Desktop, that remote server stops and ends its Claude Code engines.

The line speaks for one device only, so read the log of each device under `~/.claude/remote/run/*/remote-server.log`. Ignore it if it dates from before you wrote the settings file. The limit requires Claude Desktop 6.6395.0 or later on every device that connects.